**`phone:read:list_calling_plans`**

`phone:read:list_calling_plans` is the one granular OAuth scope behind the Phone Plans group of the Zoom Phone API. The group has two endpoints, List plan information and List calling plans, and the Zoom plugin's `granular-scopes.md` reference in Anthropic's knowledge-work-plugins repository assigns this same scope to both. It is written with either an `:admin` or a `:master` suffix.

```
phone:read:list_calling_plans:admin
phone:read:list_calling_plans:master
```